The Nutrient DWS extension for Claude Desktop provides five tools, which its Claude marketplace listing names as follows:

- `document_processor`
- `document_signer`
- `ai_redactor`
- `check_credits`
- `sandbox_file_tree`

Nutrient DWS itself is a local extension that runs as a stdio MCP (Model Context Protocol) server and is meant for processing, signing, redacting and transforming documents from Claude Desktop using Nutrient.